For a continuous primary endpoint, such as mean change from baseline in systolic blood pressure at 6 months, the clinical-trial-protocol skill in anthropics/healthcare has Section 9.2 state the expected mean difference between groups, based on 2-3 similar trials, and the common standard deviation. The statistical test is a two-sample t-test or ANCOVA (analysis of covariance) adjusting for baseline. Typical assumptions are two-sided alpha 0.05 and power 0.80, with 1:1 allocation unless another ratio is specified.